**Q: What does the infringement-triage skill in Anthropic's claude-for-legal repo do, and when would I use it?**

It is a skill in the ip-legal plugin (the IP Counsel Plugin) of the claude-for-legal GitHub repository, and it gives a first sort of an infringement question across four kinds of intellectual property: trademark, copyright, patent and trade secret. What it produces is a flag list, meaning the relevant factors and which way each one cuts. It does not produce a finding. The skill is meant for three situations: when you are assessing whether someone is infringing your IP or whether you might be infringing theirs, when a knockoff or copycat surfaces, and when you are deciding whether a matter is worth pursuing and how.